The `fallbacks` parameter enables server-side refusal fallbacks, a beta Claude API feature, on Claude Fable 5.2 (`claude-fable-5-2`) requests. After a policy decline, the API runs the same request again on the fallback model within the same call. The feature is opt-in, and a refused request just stops without it, so `claude-fable-5-2` code should include it by default. The Batches API rejects the parameter. It is unavailable on Amazon Bedrock, Vertex AI and Microsoft Foundry, and is not listed for Claude Platform on AWS.